**Where the Agent Stops: Limits and Checks Compared in Claude for Legal**

Several agents in Anthropic's Claude for Legal repository are defined partly by what they withhold or flag. The table compares them across three plugins.

| Agent | Command | What it delivers | Limit or check |
|---|---|---|---|
| Socratic Drill Sergeant | `/law-student:socratic-drill` | Questions and pushback on answers | Does not give the answer |
| Legal Writing Critic | `/law-student:legal-writing` | Structural feedback on a draft | Never rewrites |
| Research Roadmap | `/legal-clinic:research-start` | Statutes to check, case law areas, Westlaw search terms | Leads, not cites |
| Case Memo Scaffold | `/legal-clinic:memo` | IRAC-scaffolded case analysis memo | Flags research gaps |
| Clinic Intake | `/legal-clinic:client-intake` | Structured intake with cross-area issue spotting | Raises conflict flags |
| Skill Installer | `/legal-builder-hub:skill-installer` | Installs a community skill | Trust checks and skills-QA |

IRAC refers to the issue-rule-application-conclusion structure of legal analysis.

The two `law-student` agents leave the work with the student. The three `legal-clinic` agents produce material but either flag issues (research gaps, conflicts) or offer leads only. In `legal-builder-hub`, the check applies to other people's skills: Skill Registry Browser (`/legal-builder-hub:registry-browser`) searches watched registries for community legal skills, and Skill QA (`/legal-builder-hub:skills-qa`) evaluates one against the Legal Skill Design Framework, as part of a plugin built around a trust gate.

Westlaw appears in two places that should not be confused. Research Roadmap suggests search terms for it. Westlaw Deep Research comes through `cocounsel-legal`, a Thomson Reuters plugin that uses the CoCounsel Legal MCP and sits in `external_plugins/`, the directory for partner-built plugins that vendors maintain.